**Q: I've only just started with the Claude Code extension for VS Code. Where do I see what it has remembered, and where do I edit CLAUDE.md?**

Open the Customize menu. In Claude Code 2.1.274, released September 17, 2026, the VS Code extension added two entries there, one for each of your questions.

Memory shows three things: the auto-memory toggles, the saved memories, and the memory folders. Go there to see what has been saved or to find the auto-memory switches.

Instructions is the entry that edits the CLAUDE.md files. If your Customize menu has neither Memory nor Instructions, you may be on a version from before 2.1.274, when the two entries were introduced.